In one observed case, a call to the Zoom MCP tool `recordings_list` that omitted its required arguments passed the protocol layer and then broke while the server was processing it. For failures of this kind, the Zoom plugin for Claude advises comparing the parameters with the live schema that `tools/list` returns, adding whatever is missing, and trying again. The server reports the condition under code `-32603` as `Call handle error`.